Forty thousand monthly active users is the figure that Anthropic's customer story on Qodo gave for the company's IDE (integrated development environment) extension. Running on Claude, the extension moves quality checks earlier in the process: it writes tests automatically and finds bugs before code review begins, so edge cases surface while the code is still in development. Qodo calls this product Qodo Gen.